The Batch API combines with prompt caching on Claude Platform. On its own, the Batch API processes large volumes of requests asynchronously and discounts input tokens and output tokens by 50 percent each. Prompt caching prices cache writes and cache reads as multiples of a model's base input price, and those multipliers stack with the batch discount. Claude Opus 5.6 shows the base effect: standard rates of $4 input and $20 output per million tokens fall to $2 and $10 in a batch.